**The usual Okta-side cause of a failed exchange**

When Anthropic refuses to exchange an Okta token under Workload Identity Federation, look at the issuer address registered for Okta. An address that stops at the domain, leaving off `/oauth2/<auth-server-id>`, is wrong, and tokens from Okta's org authorization server are unusable for the Claude API. A valid address has the form `https://<your-domain>.okta.com/oauth2/<auth-server-id>`, or ends in `/oauth2/default` for the built-in default server. Of all causes on the Okta side, the most common is this mismatch in the federation issuer's `issuer_url`.